**Does compaction change how I should total tokens for billing on the Claude API? I've always trusted the top-level counts.**

Yes, that habit needs updating. With compaction enabled, or with the advisor tool (a beta feature in which the model running the task consults another model), some tokens are reported only in `usage.iterations` and never reach the top-level `usage` totals. A cost built from the top-level fields leaves those tokens out. Sum over the entries in `usage.iterations` instead. If you use the advisor tool, price entries of the `advisor_message` kind at the advisor model's rates: for a Claude Sonnet 5.5 executor with a Claude Opus 5.5 advisor, those entries use Claude Opus 5.5's prices.